**Keeping or dropping a usage-report Project for a folder**

To avoid naming the same claude.ai Project each time Claude Code starts in a folder, save it from the terminal by adding `--save`:

```text
/project 4b1d7e2a-9c3f-4e8a-b6d1-2f5a7c9e0b13 --save
```

Read the confirmation, since it tells you which sessions in the repository's other folders also use the Project. To stop reporting usage under it, type `/project clear`. Undoing a saved choice takes `/project clear --save`, issued in the folder where it was saved. All of these are forms of the Enterprise-plan `/project` command in Claude Code v2.1.345 and newer.